**Q: We skipped the timezone and shift questions during Claude for Manufacturing setup. Won't it just assume local time and a midnight day boundary and carry on?**

No, the plugin's config profile has those skills state the limit. Source clocks record each data source's timezone and observed skew. Without them, `root-cause-capa` and `daily-production-report` refuse to correlate across sources and report the alignment gap.

Without a shift pattern and day boundary, `root-cause-capa` cannot run its shift-clustering check and lists it among the checks that could not run. It leaves cross-midnight attribution unresolved and does not guess which day an event belongs to. `daily-production-report` cannot compute availability, so it reports output only and says why.